**Q: "TestDino Plugins" sounds plural. How many integrations does it actually list, and how mature are they?**

The Plugins & Integrations table in the TestDino Plugins README has one row. That integration is testdino-mcp, described as a "Remote MCP server for AI coding agents," and TestDino marks its status as Stable. It is the server through which agents such as Claude Code, Cursor and Codex reach a team's TestDino test data. The code for testdino-mcp lives in the GitHub repository testdino-hq/testdino-mcp, at github.com/testdino-hq/testdino-mcp. That is a separate repository from testdino-hq/TestDino-Plugins, the marketplace added when installing the Claude Code plugin.